**I've been reading up on the URL source filters for Bedrock agents in the Anthropic Terraform provider. My understanding is that an empty allowlist of custom tools isn't valid, and there's a separate option for "nothing allowed". Have I got that right?**

You have. In the `anthropic_beta_bedrock_agent` data source, which represents a Managed Agents agent on Amazon Bedrock, the allowlist is the read-only `only.tools` list under `tools.agent_toolset_20260401.configs.web_fetch.url_sources.client_tool_results`. It names the tools whose results contribute URLs that the web_fetch tool may fetch. The list must have between 1 and 128 entries, each with a different name, and an empty list is rejected. To allow no tool's results, "none" is used instead.